**Q: New to Tribe AI's Brand Voice plugin. What does it change about an internal Slack note?**

The brand-voice-enforcement skill's example, for a fictional company, replaces a vague reminder to "please refer to" the brand guidelines with this:

```
Heads up — we updated the competitive positioning section in the brand
guidelines. Two big changes:

1. Against [Competitor]: lead with implementation speed (3 weeks vs. their 3 months)
2. Against Status Quo: new stat — teams using manual processes lose 23% of pipeline to timing

Updated doc is pinned in #sales-enablement. Questions? Tag me.
```

The rewrite names the changes, says where the updated document is pinned and invites questions. Three voice attributes are at work: Direct (specific changes), Data-driven (concrete differentiators with numbers) and Approachable (a casual, helpful tone that suits Slack).